**`session_id` for `claude -p` and Agent SDK sessions**

`session_id` is the value to check when resuming a Claude Code session created with `claude -p` or the Agent SDK. Those sessions don't show up in the `claude --resume` session picker, so you can't select them from a list. If `claude --resume <session-id>` returns `No conversation found with session ID`, compare the ID you typed with the `session_id` the original run printed. For a non-interactive run, it is the `session_id` field of the `--output-format json` output.